CLAUDE.md files and a staleness table are two practices the Elisa founder covers in the Code with Claude session on coherence at Claude Code speed, according to its description on claude.com. A CLAUDE.md file goes at every directory level of the project, where it serves as a system prompt for the codebase. The staleness table exists so that the docs never rot. Elisa is the founder's Claude Code hackathon-winning project, and both practices serve architectural coherence at around 10,000 lines per day.